**Q: My validator requires `organization_id` to start with `org_`, and it rejects every effective settings response from the Compliance API. Is the prefix being dropped by mistake?**

No mistake. In the effective organization settings response, the top-level `organization_id` is a bare UUID such as `91012d09-e48b-438e-a489-1bebfd8fa6f9`. It equals the `uuid` field that the List organizations endpoint returns for the same organization, so those two match directly.

The `org_`-prefixed form you built the validator around appears in `organization_id` on Activity Feed, chat, and project records. The field name is shared, but the format is not. Give the settings response its own rule that accepts an unprefixed UUID, and keep the `org_` check for those other record types.